A compliance team that wants to examine what goes into Claude, and to apply its policy before Claude receives it, can do so on an Enterprise plan. Prompts, the responses returned by tool calls, and text from files that users upload can all be inspected first, with policy enforced at that point. The Claude Enterprise feature that provides this is called inference hooks.